# Troubleshooting a refused bucket attach in Enterprise Frontier Safeguards

Enterprise Frontier Safeguards (EFS, beta) on Claude Platform can keep a workspace's Sealed Safety Data in a bucket in your own cloud account, an arrangement called customer-owned storage. With the Admin API, you attach an Amazon S3 bucket by updating the workspace with `POST /v1/organizations/workspaces/{workspace_id}`. When that request fails, read `error.details.error_code` and find it below.

**`human_review_on_with_external_storage`.** Anthropic Human Review is still switched on for the workspace. Add `human_review` with type `disabled` to the request that attaches the bucket.

**`approval_required`.** Anthropic hasn't approved your organization to turn Anthropic Human Review off.

**`workspace_policy_violation`.** The refusal comes from your own organization's policy. One example is a policy that requires Anthropic Human Review.

**`baa_confirmation_required`.** Your organization has a Business Associate Agreement (BAA). Go to the Claude Console, turn on EFS there, and select the checkbox about protected health information.

**`storage_not_attachable`.** There are two usual causes. Either the bucket hasn't been activated, or `external_storage_id` doesn't identify an External Storage in your organization. An External Storage is Anthropic's record of your bucket. Activate the bucket or fix the ID, then resend. A `message` that names some other reason is a matter for your Anthropic account team.

**`storage_profile_mismatch`.** The workspace and the bucket need matching user profiles, or neither may have one. Follow the instructions in the `message`.

**`transcripts_storage_required`.** The request has to set `transcripts_storage` as well.

A request that fails with one of these codes changes nothing, unless its `message` lists changes that were saved.